**Q: Dragging precisely on my trackpad is painful. Are there other ways to select text in Claude Code's fullscreen view?**

Several. Fullscreen rendering, a research preview in the Claude Code CLI, supports these ways to select text in the conversation:

- Click and drag across any text.
- Double-click to select a word, file path, or URL.
- Triple-click to select the line.
- Click where the text starts, then hold `Shift` and click where it ends, with no dragging.

In some terminals `Shift`-clicking does not select the text. There, double-click a word, extend the selection with `Shift` and the arrow keys, and press `Ctrl+C` to copy it.